To get Anthropic's plugin for vendor reviews, process documents, change requests and other business operations work, a user takes two steps. Step one registers the marketplace with `claude plugin marketplace add anthropics/knowledge-work-plugins`. Step two runs `claude plugin install operations@knowledge-work-plugins`, in which the part before the `@` is the plugin and the part after it is the marketplace. The result is the Operations plugin from the anthropics/knowledge-work-plugins repository on GitHub.